An engineer maintains an internal catalogue of Claude Platform features for his company's developers, with one column per data handling status. A team building an equipment-maintenance assistant asks him to add whatever would let their assistant remember earlier repairs across conversations, so he needs a complete row.

The entry is the memory tool, which lets Claude write notes to files under `/memories` and read them in later sessions, with the application running each file operation. In the HIPAA column he can record Eligible: the memory tool is eligible for HIPAA readiness, and its data handling entry lists no further HIPAA details or restrictions. The zero data retention status differs, because it is Eligible with restrictions that apply to Covered Models. Both statuses concern Messages API requests to `/v1/messages` with the `memory` tool.